A stop sequence is a string registered on a Claude API request that ends generation when the model emits it. Used as a content-aware early exit, it saves output tokens on requests that cannot be completed. The developer picks a sentinel for the model to emit when it cannot proceed, for example:

```
<CANNOT_REVIEW>
```

The response then stops at the sentinel, and no tokens go to an explanation.